Prefix-check failures should stay visible when Claude API requests pass through a library, proxy or gateway. On models with preserved thinking, a request fails the prefix check when a changed system prompt, tool list or earlier message has invalidated thinking, and it can get a 400 error. The intermediary should not hide that error. Recovering on the caller's behalf is an option, but the intermediary must then say that it did so, because the change remains in the caller's history.